A museum's web administrator, Ines, is bringing back the audio-guide chatbot from last year's exhibition. She finds three old Claude API keys in the organization: one that a colleague archived, one that passed its expiry date, and one that was merely disabled. She hopes to reuse whichever is most convenient.

Only the third is a candidate. The Claude API's Enable API Key endpoint, `POST /v1/organizations/api_keys/{api_key_id}/enable`, belongs to the beta organization API and is meant for keys that are disabled. An archived key can't be turned back on, and neither can an expired one.

Ines therefore puts the disabled key's ID in place of `{api_key_id}` and sends the POST request, after which that key's `status` becomes `active`. If the disabled key were an Admin API key, she could turn it back on only in the Console.